Step 9.4 of the fictional Acme Insurance manual (desk_agent eval, Anthropic's claude-cookbooks) prices parts and labor with "lower of" rules. A part is paid at the lower of the billed price and the list price in Appendix A, the parts catalogue. Labor equals the lower of billed hours and Appendix A book hours, multiplied by the lower of the shop's rate and the section 3.4 cap for the shop's state and that labor type. If a line surviving the area and duplicate checks has book hours that include labor for other catalogue numbers, those numbers get no labor anywhere on the estimate, but their parts are paid.